**We left "Chat and Cowork unified" off in our custom roles, so our chat-only staff will never get the agentic features. That stays true, doesn't it?**

It stops being true if your Claude Enterprise organization has a deprecation date for the separate chat and Cowork experience. That date is in the email sent to your organization's admins. After it passes, Cowork, Cowork in the cloud, and Chat and Cowork unified are no longer separate role capabilities.

From then on, custom role members with Chat in any of their roles have unified Claude, the experience that combines chat and Cowork, including its agentic capabilities. This holds even where Chat and Cowork unified or Code execution and file creation was turned off.